Confident AI Client is a plugin in the Claude marketplace, listed at claude.com/marketplace/plugins/confident-ai-client. It provides skills for managing Confident AI resources programmatically, and those skills work with the Confident AI Admin SDK, whose identifier is `confidentai`. According to its listing, the plugin covers six kinds of things: organizations, projects, members, roles, governance policies, and API keys.